# Welcome letter to a new administrator of a Console-only organization

You have inherited the integration that reads our Activity Feed from the Claude Compliance API (`GET /v1/compliance/activities`). Here is what our account structure means for its key.

We are a standalone Claude Console organization, which means we have no parent organization. An organization like ours cannot create a Compliance Access Key (`sk-ant-api01-...`). When a suggested fix tells you to create one, it does not apply to us. What we can use is a Console Admin API key (`sk-ant-admin01-...`), and it lets us query the Activity Feed as long as it was created while the Compliance API was enabled.

That timing condition matters. An Admin API key created while the Compliance API was not enabled for the organization does not carry `read:compliance_activities`, so the feed answers it with a 403 `permission_error`. In general this 403 has two remedies: a new Compliance Access Key that includes `read:compliance_activities`, or a Console Admin API key that was not created while the Compliance API was disabled. Only the second is open to us.

The key has a limit on what it reads. A key created on the Admin keys page in the Claude Console can't hold `read:compliance_org_data`, so it can't read organization metadata. If someone asks you to pull roles or groups with it, expect a 403.

Note the key's expiration date as well, if it has one. Once that date passes, calls return a 401 with the message `API key has expired.`, and the answer is to create a new key. Compliance Access Keys are created without an expiration date, so this message concerns the Console Admin API key type that we use. Create the replacement while the Compliance API is enabled so that it carries the feed scope.